A developer who builds a recipe assistant on Claude runs `/claude-api hillclimb`, the flow that improves an app by running a fixed eval, reading the failures, changing the code and running again. Her eval is slow, and she wants to keep asking questions about earlier failures while it runs. Her first idea is to hand the run to a helper agent.

In an interactive session, the hill-climbing loop launches the eval runner as one `Bash` call with `run_in_background: true`. The background job is the eval command itself, with no `Agent` or subagent wrapped around it. An eval run can take minutes to hours, and putting it in the background keeps the conversation free for her questions. When the command exits, a completion notification arrives in the session, so she can discuss the recipe failures in the meantime.